The Default Attack Surface Reduction stage of the Claude Security plugin's attack-surface-analysis skill names situations in which Claude should pause and ask the user. One arises when a reachability trace cannot be completed but the candidate ranks high on complexity times exposure. Another arises when a gate, a patch that restricts reachability, cannot avoid changing behavior for some non-default configuration; in that case Claude is told to ask whether the user is aware of the tradeoff.